Every Friday, freelance photographer Dele spends time clearing shop promotions and mailing-list digests that bury his clients' messages. The email-agent demo in Anthropic's claude-agent-sdk-demos repository includes an example listener for this chore. Listeners are TypeScript scripts that run when an event occurs, and `auto-archive-newsletters.ts` (id `auto_archive_newsletters`) uses `event: "email_received"`, so it runs when a new email arrives and automatically archives newsletters and promotional emails. Its handler lowercases the sender and subject first. An email counts as a newsletter when the sender contains "newsletter", "noreply" or "no-reply", or the subject contains "unsubscribe". For anything else the handler returns early, so a client message that matches none of the four tests is left alone.

```typescript
export async function handler(email: Email, context: ListenerContext): Promise<void> {
  const from = email.from.toLowerCase();
  const subject = email.subject.toLowerCase();

  const isNewsletter =
    from.includes("newsletter") ||
    from.includes("noreply") ||
    from.includes("no-reply") ||
    subject.includes("unsubscribe");

  if (!isNewsletter) return;

  await context.archiveEmail(email.messageId);
}
```